After rolling out Claude Code on a Team or Enterprise plan, an administrator may want to see how widely it has been adopted and how much it is used across the organization. The feature that tracks this is Claude Code Usage Analytics. Both of those organizational plans support Claude Code, with guidance available on setup, model configuration and security reviews.